**I send Claude's thinking blocks back on each turn. Does the model use them, and do I pay for them?**

On Claude models that run the prefix check, a feature called preserved thinking decides this. It determines whether the model can use a thinking block that your code returns from an earlier turn, which is how Claude builds on reasoning it already did. The prefix check confirms that `system`, `tools` and the earlier messages are unchanged since the block was produced.

On models with preserved thinking, such as Claude Opus 5.5 and Claude Sonnet 5.5, usable blocks remain in context and are billed as input. Send every assistant turn back exactly as the Claude API returned it.